**Q: We only have exports of our maintenance history, with no live CMMS connection. I'm guessing `breakdown-diagnosis` still emits the same downtime record shape?**

That guess is right: in the claude-for-manufacturing plugin, the downtime record contract does not change when no connector to a CMMS (the maintenance ticket system) is live. What differs is where some values come from. The `maintenance_wo` field, which holds the maintenance ticket, and `cited_work_orders`, which lists the maintenance work orders supporting the leading cause, are populated from exported maintenance history rather than live tickets. The `pm_adjustment_proposed` field, which records whether a PM plan change was drafted, may be false because the current PM interval was not readable. Disclosure does have to change: the report's freshness banner names the record as export-sourced.